**Default access** is the label that a plugin's row menu uses for its availability setting in the **Organization settings** of a Claude Team or Enterprise organization. Availability controls whether members in claude.ai and Cowork can see the plugin, install it if they want it, receive it installed automatically, or must keep it on. The same setting appears under two other labels: the plugin table calls it **Audience**, and the version that applies to a user group is called **Group access…**.